**Streaming a long Claude response in Python with up to three resumes**

This Python code asks `claude-opus-5-6` for a long document and lets the Anthropic SDK send at most three resuming requests if the turn pauses:

```python
from anthropic import Anthropic, BetaAutoResumeMiddleware

client = Anthropic(middleware=[BetaAutoResumeMiddleware(max_resumes=3)])

with client.beta.messages.stream(
    model="claude-opus-5-6",
    max_tokens=32768,
    messages=[{"role": "user", "content": "Write a long handbook on database backups."}],
) as stream:
    response = stream.get_final_message()

print(response.stop_details)
```

The stream call sets no resumption parameter or beta header, because the client's middleware supplies both. That middleware, the Python helper for the Resumable Messages beta, is `BetaAutoResumeMiddleware`.